**Q: I figured one 10-K would cover the three years of history the 3-statement-model skill wants. Can I just use the latest one?**

One filing falls short. The skill's SEC filings reference (model-builder plugin, Anthropic's anthropics/financial-services repository) requires at least 3 years of historical income statement, cash flow statement and balance sheet data. A 10-K provides 3 years of income statement and cash flow figures, but only 2 years of balance sheet. The third year's balance sheet therefore has to come from the prior year's 10-K. If the model needs quarterly granularity, 10-Qs fill that in.